**Tidying access groups after a reorganization**

Two teams at Olumide's insurance brokerage merged last week. He needs to look at each team's access grouping in the Anthropic organization, adjust the one that survives, and get rid of the leftover.

All three steps act on a single RBAC (role-based access control) group at /v1/organizations/rbac_groups/{rbac_group_id}, and the Anthropic TypeScript SDK has a method for each. `client.organization.rbacGroups.retrieve(rbacGroupID)` reads the group with GET. `client.organization.rbacGroups.update(rbacGroupID, { ...params })` changes it with POST. Those two both return an `RBACGroup`. `client.organization.rbacGroups.delete(rbacGroupID)` removes the group with DELETE and returns `DeletedRBACGroup`. Only `update` takes a params object; `retrieve` and `delete` need just the group ID.

```ts
// client is the Anthropic SDK client; params holds the changes
const kept = await client.organization.rbacGroups.retrieve(keptGroupID);
const updated = await client.organization.rbacGroups.update(keptGroupID, { ...params });
const deleted = await client.organization.rbacGroups.delete(leftoverGroupID);
```